**Q: I'm new to Claude API user profiles and am mapping the response into our database. What does each field inside `external_user_details` mean?**

A user profile is a record of an entity that your platform serves through the API. Its `external_user_details` object holds seven values that the platform states and Anthropic does not verify:

- `account_status` is the account's status on your platform: `active`, `suspended` or `blocked`.
- `entity_type` is `individual`, `business`, `non_profit` or `government`.
- `country` is an ISO 3166-1 alpha-2 code, such as `US`.
- `email_hash` and `name_hash` are hashes that the platform computed.
- `onboarded_at` is when the entity opened its account, in RFC 3339 format (UTC).
- `reference_id` is your own reference for the entity.

Each is `null` until supplied. The legacy `user-profiles-2026-03-24` and `user-profiles-2026-08-18` beta headers omit the object.